**I finished a practice debate and some answers got marked weak, but I don't really get why. Can Claude dig deeper?**

Continue the conversation and ask Claude to review each weak point from the session. It helps to request four things per point, as this prompt does:

```
Review my responses from the practice session. From each weak point you identified, explain: (1) why it was weak, (2) what assumption I made that was flawed, (3) show how a skilled debater would have exploited that gap, and (4) a stronger version of what I could've said.
```

The result is detailed feedback on where your arguments fell short, with an improved answer for each weak spot.